**Can a short "here you go" ride along with my tool output?**

*Hello! Newbie here. Claude asked for a web fetch and my `run_command` tool together. It feels rude to reply with bare data, so may I add a sentence?*

Leave the sentence out. In a Claude API turn that mixes a server tool (run by Anthropic, like `web_fetch`) with a client tool (run by your code), the follow-up user message must contain `tool_result` blocks and nothing else, one per client `tool_use` block:

```json
{
  "role": "user",
  "content": [
    {
      "type": "tool_result",
      "tool_use_id": "toolu_01PjgRJLbXrXEMZwDNYLnBqk",
      "content": "Linux demo-host 6.8.0-52-generic x86_64 GNU/Linux"
    }
  ]
}
```

Extra content before or after the results makes the request fail. When you have more to tell Claude, wait until the turn completes and send it as a separate user message.